**Q: How do I make a Claude chatbot feel less sluggish? I'm calling Claude on Vertex AI.**

Use response streaming. A standard Claude API call hands back the reply only once it is complete, and because generation can take 10-30 seconds, the user waits that long with nothing to read. Streaming lets users see the text appear chunk by chunk as Claude generates it. If someone asks "What is quantum computing?", your server receives pieces such as "Quantum", "computing" and "is", and forwards each to the app as it arrives. The user watches the answer build up on screen, which makes the chat application feel much more responsive than a spinner followed by a finished block of text.